**Questions and answers about the prefix check on Claude thinking blocks**

*When does the check run?* It runs whenever a request sends thinking blocks back to a model with preserved thinking. A thinking block carries reasoning that Claude produced earlier in the conversation.

*Which models support it?* The feature is stable, and the supported model IDs are `claude-fable-5-2`, `claude-mythos-5-2`, `claude-fable-5-1`, `claude-mythos-5-1`, `claude-opus-5-6`, `claude-opus-5-5`, `claude-sonnet-5-6`, `claude-sonnet-5-5` and `claude-haiku-5-5`.

*What exactly is compared?* The check looks at each block's prefix, meaning `system`, `tools` and all the messages that came ahead of the block. Claude reasoned about precisely that content when it wrote the block, so that content is what has to match.

*What makes a request fail?* There are two kinds of cause. The first is an edit: `system`, `tools` or an earlier message differs from what it was when Claude produced the block. The second concerns the blocks themselves: one that sat between other thinking blocks has been omitted or relocated.

*Isn't this just prompt caching?* The two are similar, but the cost of a change differs. With prompt caching, a change only misses the cache. With the prefix check, a change makes the thinking that follows it invalid.

*Will I always see an error?* No. A failed check may or may not return a 400 error, and the outcome depends on the model. Claude Fable 5.1, Claude Opus 5.5, Claude Sonnet 5.5 and Claude Haiku 5.5 are marked "Possible 400 error": the request is either rejected, or the failing blocks reach the model as ordinary, billed input. Defensive code handles both the 400 error and the case with no error.